**Q: Do I still need "think carefully" in my prompts for Opus 5.5?**

No. Anthropic recommends deleting "think hard" and "think carefully" from prompts written for Claude Opus 5.5. Thinking is always on for this model, and it decides how much to think from two inputs: your request and the effort level, a setting whose higher values make the model think longer. Anthropic tested removing those lines and reported, in a November 12, 2026 article on using Opus 5.5 for knowledge work, that replies started sooner and that there was no clear drop in quality.